"User not found. Please check the email address." is the text an end user would see for Zoom error code 1001, and "Invalid request. Please check your input." is the text for Zoom error code 300. Both pairings sit in an `errorMap` object keyed by Zoom's numeric error code, which is read as `errorMap[error.code]`. They come from the REST API common-errors reference of the partner-built Zoom plugin in anthropics/knowledge-work-plugins, inside its example JavaScript function `getUserFriendlyError`.

```javascript
1001: 'User not found. Please check the email address.',
300: 'Invalid request. Please check your input.',
```